**A search hook that went quiet after an upgrade**

Callum counts how often his code-review agent searches the repository, using a hook that watches the Grep and Glob tools. After he upgraded the Claude Agent SDK for TypeScript, the counter dropped to zero, although the agent was clearly still finding files.

Version 0.3.162 changed the default. From that release, Agent SDK sessions on native builds defaulted to fast embedded `find`/`grep` search in Bash, matching the interactive CLI, instead of always registering the dedicated Grep and Glob tools. Callum's searches now run as Bash commands, so a hook on Grep and Glob does not see them.

To keep the dedicated tools, for example to intercept searches through the `canUseTool` permission callback or through hooks, he can name Grep and Glob in the `tools` option or reference them in `allowedTools`. Callum names them in `tools`, which keeps them registered for his hook.